The questions that come up most often on forums about Zoom REST API integrations are collected in one checklist that Claude can use when debugging. They range from "Invalid access token" errors to webhook verification and recording downloads. That checklist belongs to the rest-api skill of the Zoom plugin, a partner-built Claude plugin for planning, building, and debugging Zoom integrations in Anthropic's knowledge-work-plugins repository on GitHub, and it carries the title "Forum-Derived Top Questions (REST API)".